**Glossary: Go SDK types behind the MCP connector (beta)**

The MCP connector is a beta feature of the Claude API that connects a request to an MCP (Model Context Protocol) server. These are its types in the Anthropic Go SDK, all used with `client.Beta.Messages.New`.

**`anthropic.BetaRequestMCPServerURLDefinitionParam`.** One server entry in `MCPServers`. `URL` holds the address, for example `https://mcp.example.com/mcp`. `Name` holds a label such as `my-server`, which the toolset must quote exactly.

**`anthropic.BetaMCPToolsetParam`.** The tool-side entry. It goes into `Tools` through the `OfMCPToolset` variant of `anthropic.BetaToolUnionParam`, and its `MCPServerName` field selects the server by repeating that server's `Name`.

**`anthropic.BetaMCPToolDefaultConfigParam`.** The type of the toolset's `DefaultConfig` field, which stores the default setting for the server's tools.

**`anthropic.BetaMCPToolConfigParam`.** The value type of `Configs`, a `map[string]anthropic.BetaMCPToolConfigParam`. Each key is a tool name, and each value is the setting for that one tool.

**Allowlist mode.** A combination of the two previous entries, with no type of its own. `DefaultConfig` gets `Enabled: anthropic.Bool(false)`, and every permitted tool, `search_tickets` for instance, gets `Enabled: anthropic.Bool(true)` in `Configs`.

**`anthropic.BetaMCPToolUseBlock`.** A response block for an MCP tool call, with `ServerName`, `Name` and `Input`.

**`anthropic.BetaMCPToolResultBlock`.** A response block for the outcome of a call. `IsError` flags a failure, and `JSON.Content.Raw()` gives the raw content.

A type switch on `AsAny()` separates the two response blocks:

```go
for _, block := range response.Content {
    switch b := block.AsAny().(type) {
    case anthropic.BetaMCPToolUseBlock:
        fmt.Println("call:", b.ServerName, b.Name, b.Input)
    case anthropic.BetaMCPToolResultBlock:
        fmt.Println("result:", b.IsError, b.JSON.Content.Raw())
    }
}
```